Finding out which error codes a Claude API SDK method can return starts with that method's doc comment, which names the matching class or constant for each one. The namespace of one code's class is not a safe guide to another's, so locate a class by searching for its name in the SDK's source code. When the goal is every code across the API and not just those of one method, look up `ErrorDetails` in the API reference.